A hobbyist writing a Python script for a beekeeping club wants Claude Opus 5.6 to compare hive designs with a moderate amount of token spending, then print only the readable answer.

The effort parameter sets how many tokens Claude spends, and the Messages API reads it from `output_config`. The `medium` level is a balanced approach with moderate token savings. In the Python SDK:

```python
client = anthropic.Anthropic()

response = client.messages.create(
    model="claude-opus-5-6",
    max_tokens=4096,
    messages=[
        {
            "role": "user",
            "content": "Compare top-bar and vertical hives for a beginner",
        }
    ],
    output_config={"effort": "medium"},
)

for block in response.content:
    if block.type == "text":
        print(block.text)
```

The reply arrives as a list of blocks in `response.content`. The loop checks each block's `type` and prints `block.text` only for blocks of type `"text"`.